**Uploading `report.pdf`: leave the `@` off**

Someone who has written `system: "@./prompts/researcher.txt"` in an `ant` request body might expect every path to start with `@`. That prefix exists to inline what a file contains into a body field. Uploading is a separate case, because the flag already expects a path and takes it bare. To upload a PDF with the Claude API's CLI, give the plain path to `--file` on `ant files upload`:

```bash
ant files upload --file ./report.pdf
```

The same holds for the CLI's other path-taking flags.